A developer at a tutoring company wants her Windows app to report each stage of a lesson call: waiting, connecting, live, over, or broken. The Windows Meeting SDK guide in the partner-built Zoom plugin (anthropics/knowledge-work-plugins) shows how in its full-implementation example, a pattern meant for important callbacks.

The example implements `onMeetingStatusChanged(MeetingStatus status, int iResult)`, the callback that fires when the meeting status changes, as a `switch` on `status`. It has five named cases: `MEETING_STATUS_IDLE`, `MEETING_STATUS_CONNECTING`, `MEETING_STATUS_INMEETING`, `MEETING_STATUS_ENDED` and `MEETING_STATUS_FAILED`. Any other value reaches `default`, which logs an unknown status. This excerpt shows the first and last branches:

```cpp
switch (status) {
    case MEETING_STATUS_IDLE:
        std::cout << "[MEETING] Status: IDLE" << std::endl;
        break;
    // CONNECTING, INMEETING, ENDED and FAILED cases
    default:
        std::cout << "[MEETING] Status: UNKNOWN (" << status << ")" << std::endl;
        break;
}
```

Each case logs its status and ends with `break`.